`read:claude_tag`, `write:claude_tag` and `read:plugins` are the scopes an Enterprise Admin API key needs to manage the plugins of a Claude Tag Bundle, which gives Claude tools in Slack. The first reads a Bundle's plugins, the second changes them, and the third finds your organization's plugin IDs. Put the key in `ANTHROPIC_API_KEY`. You also need the Bundle's `capp_` ID and the general prerequisites of the Claude Tag API, a beta for Claude Enterprise organizations only.